**Planning a custom Agent Skill that fetches live exchange rates and needs a niche Python library. Any gotchas before I build it for the Claude API?**

Both parts of that plan will fail. On the Claude API, Agent Skills (folders of instructions, scripts and resources) execute inside the code execution container, and that container has three limits:

- It has no network access, so a Skill's script can't make an external API call for the rates.
- Packages can't be installed at runtime. Only the packages pre-installed for the code execution tool are available, so check that your library is among them.
- The environment is isolated. Each request gets a fresh container unless you specify the ID of an existing one.